**Q: I keep hearing the name Claude Duet. It's another chat app where nothing happens until I type a prompt, right?**

No, Anthropic describes it the other way around. Claude Duet is an Anthropic app for busy professionals in which Claude works as a proactive agent, meaning that Claude comes to you first. According to Anthropic, in Claude Duet Claude knows what needs you and keeps work moving without constant prompting. That description comes from Anthropic's announcement of "Meet Claude Duet: Your Proactive Agent for Work," a live webinar scheduled for Dec 17, 2026, where the team that built the app was set to show how this works.